Hannah's fitness app keeps a separate set of agent notes for every customer. To remember whose notes are whose, she has been squeezing customer numbers into the text that the agent reads.

The `metadata` field of a Claude API memory store (beta) is meant for this bookkeeping. A memory store is a named container for agent memories, and its optional `metadata` holds string key-value pairs for the developer's own use, such as the end user that the store belongs to. The agent doesn't see these pairs. Hannah sets them in the body of `POST /v1/memory_stores`:

```json
{
  "name": "Training notes",
  "metadata": {"end_user": "customer-4821"}
}
```

One limit affects her design: lists can't be filtered by metadata, so she can't ask the API for only the stores tagged with a given customer.